**Q: I've got one rule Claude absolutely has to follow: summaries must stay under 200 words. I wrote it once in the middle of a long system prompt. Isn't saying it twice redundant?**

For a constraint that must be followed, repetition is the recommended approach. State it early in the system prompt, the instructions that set up Claude's task, and restate it near the end of the context. Large language models weight the beginning and end of a context window more heavily, so a rule mentioned once in the middle is in the position most likely to be missed. A layout like this covers both edges:

```text
Keep every summary under 200 words.

[background, documents, other instructions]

Reminder: keep every summary under 200 words.
```